A computer science tutor named Devon opens the settings file for his Discord bot and wants a map of it before he changes anything. The bot reaches Claude Code through the Discord plugin in anthropics/claude-plugins-official, whose settings live in `~/.claude/channels/discord/access.json`.

Eight top-level keys appear in that file. `dmPolicy` and `allowFrom` decide how direct messages are handled and who may send them. `groups` lists the server channels where the bot is active, and `mentionPatterns` holds regexes that count as mentioning it. The remaining four shape delivery: `ackReaction` is the reaction added on receipt, while `replyToMode`, `textChunkLimit` and `chunkMode` govern how long replies are split and threaded. The `/discord:access` commands edit this same file, and the server re-reads it on every inbound message, unless `DISCORD_ACCESS_MODE=static` pins the config loaded at boot.